A volunteer team behind a Tier 1 MCP SDK for Go is short on time and keeps postponing the chore of flagging features the specification is retiring. One member asks whether anything happens if they skip it release after release.

Something can. SEP-2596, the Model Context Protocol deprecation policy (created 2026-04-17, Final), makes surfacing Deprecated features a conformance criterion for Tier 1 status in the SDK Tiering System. After the deprecating revision is released as Current, the SDK MUST mark the matching API in its next release, in Go with the `Deprecated:` doc convention, and SHOULD emit a runtime warning when the feature is used. A Tier 1 SDK that persistently fails to surface a Deprecated feature is subject to the Tier Relegation Process in SEP-1730.

SEP-2596 is kept as a historical record and does not show changes made after finalization.